**Per-token prices for Haiku 5.5, Sonnet 5.5, Opus 5.5, Fable 5.2?**

Anthropic's model comparison of November 12, 2026 gave these prices per million tokens, input first and output second, for usage billed by the token:

| Model | Input / output |
|---|---|
| Claude Haiku 5.5 | $0.10 / $0.50 |
| Claude Sonnet 5.5 | $2 / $10 |
| Claude Opus 5.5 | $4 / $20 |
| Claude Fable 5.2 | $8 / $40 |

One condition applies to Haiku 5.5: the $0.10 / $0.50 rate covers prompts up to 100k tokens, and longer prompts cost $0.50 / $2.50. At list price, Opus 5.5 cost twice as much per token as Sonnet 5.5 and half as much as Fable 5.2.